An interface built on the Claude Agent SDK for TypeScript might offer the user suggested prompts that fit the conversation so far. Suggestions drawn from the current conversation context can be requested through a method of `Query` that was introduced in version 0.2.47 of the SDK. That method is named `promptSuggestion`:

```ts
promptSuggestion()
```